**Q: I have an `environment` list under `autoMode` in `managed-settings.json` and figured it adds to the built-in entries. Auto mode now judges some actions differently in Claude Desktop. Related?**

Probably. For third-party deployments, Claude Desktop v6.6395.0 (2026-11-17) changed an `environment` list under `autoMode` in Claude Code's `managed-settings.json` to replace the built-in entries, as it does in a terminal. With the built-in entries gone, Auto mode may judge some actions differently.

To keep the built-in entries, add `"$defaults"` to the list alongside your own entries:

```json
{
  "autoMode": {
    "environment": ["$defaults"]
  }
}
```